An agent that shouldn't work alone has three options in the Anthropic Terraform provider: passing tasks to subagents, launching workflow runs, and asking an advisor model. The corresponding settings are `subagents`, `workflows`, and `advisor`. They sit one level below the argument itself, inside an object keyed by a dated type name. On the beta Claude Managed Agents resource `anthropic_beta_agent`, that key is `multiagent_20261001` and the argument is `multiagent`:

```hcl
multiagent = { multiagent_20261001 = { ... } }
```